Security posture and the remote session list with `order_by=updated_at` (remote sessions run in the cloud) are two Compliance API cases where a lower limit applies alongside the shared one of 600 requests per minute per parent organization. Their `anthropic-ratelimit-requests-*` headers follow one rule. If one of the two limits refused the request, the headers describe that limit. Otherwise they describe whichever of the two has fewer requests left.